The same download works on Ana's laptop and fails on Ben's. They are building a theater box-office assistant, and on Ben's machine the server's container can't launch the programs it ships with. The only difference they can find is `umask 077` in Ben's shell profile.

That line explains it. A umask controls which permissions new files lose. When the release archive of self-hosted Claude Managed Agents is extracted under a umask stricter than `022`, its binaries lose execute permission for other users, and the server container can't start them.

Changing the umask alone doesn't repair files that are already on disk, so Ben has to extract again after setting it to `022`. In the command, `<archive>` stands for the archive's name without `.tar.gz`:

```bash
umask 022
tar -xzf <archive>.tar.gz && cd <archive>/compose
```

He then starts the stack with `docker compose up --build -d`.